**Collecting an API key through a link**

Hannah is wiring an assistant to a stock-photo service, and her server can't continue until the user supplies an API key. Her first draft puts a text box for the key in an ordinary client form.

The Model Context Protocol (MCP), specification 2026-07-28, intends form-mode elicitation for non-sensitive information only. Elicitation is the `elicitation/create` request by which a server asks the user for something through the client, and it has a second mode that works via a URL. The specification's example for sensitive data uses these params:

```json
{
  "mode": "url",
  "url": "https://mcp.example.com/ui/set_api_key",
  "message": "Please provide your API key to continue."
}
```

Here `url` is the page the user should navigate to, and `message` tells them why. Hannah swaps in her own page's address and drops the form schema, since URL-mode params consist of `mode`, `url` and `message`.